An entry in `.mcp.json` does not prove that a connector works, and marking it as working on that basis alone would lead users to believe something is wired up when it isn't. To avoid this, Claude is told to reserve ✓ for integrations where an MCP tool call has really succeeded and to give configured-but-untested ones a ⚪ plus a single line explaining how to confirm them. The rule appears in `cold-start-interview`, a skill of the `product-legal` plugin in Anthropic's anthropics/claude-for-legal repository.